**Q: My cleanup job treats every Compliance API 403 as "wrong scope, make a new key." Any case where that logic breaks?**

Yes, on deletes. For a project in the new projects experience, the Compliance API's project and file deletes can return a 403 that has nothing to do with scope: the delete was refused by organization settings. Creating a key with more scopes targets the wrong cause.

This response usually carries an error code, though not always. When a Compliance API response includes one, it is in `error.details.error_code`, so have the job inspect that field on 403s from project or file deletes. By contrast, a scope failure on a delete endpoint lists your key's scopes after `Got:` and the required scope after `Needed:`.